`anthropic.tools` contributes one name, `ToolError`, to Anthropic's example Python driver for Claude's beta browser toolset. Its submodule `anthropic.tools.browser` provides the base class along with the result, state, and context types. The input types of the members, which are the individual browser actions, come from `anthropic.types.beta`:

```python
from anthropic.tools import ToolError
from anthropic.tools.browser import (
    BetaAbstractBrowserToolset20260801,
    BetaBrowserNavigateResult,
    BetaBrowserState,
    BetaScreenshotResult,
    BetaToolsetCallContext,
    BetaURLContext,
)
from anthropic.types.beta import BetaBrowserLeftClickInput
```